Before a lab meeting, a principal investigator asks her graduate student why they should fit one model to both their gene data and their surface protein data instead of treating them as two separate analyses. The samples also came from several batches.

The student can point to totalVI, the model that the scvi-tools skill in Anthropic's Bio-Research plugin uses for CITE-seq data (RNA plus surface proteins measured as antibody-derived tags). According to the skill's reference `citeseq_totalvi.md`, totalVI jointly models both modalities for four purposes: to integrate across batches, to denoise the protein signal, to learn a joint latent representation, and to enable cross-modal imputation. The first purpose addresses their multiple batches directly. The joint latent representation gives a single space, built from RNA and protein together, which the reference then uses for clustering and UMAP plots.